API tracing has three supported cloud platforms: the Claude API, Claude Platform on AWS, and Claude Models on Google Cloud (Anthropic managed). The same three apply when this OpenTelemetry option is combined with SDK tracing from the Anthropic SDK. SDK tracing used alone is a different case, as its platform availability is defined separately and should be checked on its own.